# Worked example: escalating effort with Claude Opus 5.5

A team runs coding tasks on Claude Opus 5.5 and can tell from tests whether each attempt passed. It currently sends everything at `high` effort, where effort is the Claude Platform setting that trades cost for intelligence. The team is considering escalation, which means making a first pass and re-running only the failures at `high`.

**Step 1: look at single passes.** On Anthropic's subset of the SWE-bench Pro software engineering benchmark, Claude Opus 5.5 at `low` trailed `high` by about 8 points and cost about a third as much per task. At `medium`, its default, it trailed by about 2.5 points for about 70% of the cost. Taken alone, `low` gives up the most quality.

**Step 2: add the re-run.** Anthropic computed these policies task by task from the same runs. Ranges span the run pairings.

| Policy | Solved | Cost (USD) |
| --- | --- | --- |
| Everything at `high`, no re-run | 94.8% to 95.8% | $0.29 |
| `low`, then `high` on failures | 96.4% to 97.5% | about $0.17 |
| `medium`, then `high` on failures | 96.0% to 97.1% | about $0.24 |
| `high`, then `high` on failures | 96.9% | $0.31 |

**Step 3: compare.** Starting at `low` solved more than a single `high` pass and cost about $0.12 less. It was also about $0.07 cheaper than starting at `medium` and about $0.14 cheaper than repeating `high`, with solve rates in a similar range.

**Step 4: check the cost basis.** The dollar figures reflect prompt caching as a customer's organization is metered. Each request's earlier prompt was billed as a cache read and its new tokens as a 5-minute cache write, using the runs' usage records and a check against a customer ledger. The team adopts `low` first as its candidate and confirms it on its own tasks, priced the same way.